**Timeline: how one supplier row fills up in the supplier-quote-request skill**

In the Claude for Manufacturing plugin, the supplier-quote-request skill gives each sourcing event a line stating Trigger, Breaks, Due and Status, and a table with the columns Supplier, Approval, Drafted, Sent (per buyer), Due, Response and Chased. The plugin's sample event, `SRC-2026-10-14-PN-4471-B-BO`, shows the sequence.

**2026-10-14, drafting.** A draft is shown and the status is `drafted`, meaning not sent as far as the skill knows. Even an instruction like "send them out" yields only the drafts and a plain statement that nothing was sent. The skill calls no send tool, holds M365 as read-only, and leaves the buyer to send from their own mailbox.

**2026-10-14, the buyer reports sending.** Only the buyer's word moves the status to `sent`, recorded with their date and their wording. The earliest date reported this way is `rfq_issued_at`, which closes Chain 5's handoff segment.

**2026-10-22, a bid arrives.** Example Finishing's bid is ingested at step 11, with its source, making it `responded`. The Response cell points to `sourcing/SRC-2026-10-14-PN-4471-B-BO/example-finishing.bid.txt` on the Open work page. That file is the record defined in `shared/contracts/supplier-bid.md`, while `source_ref` leads back to the supplier's original PDF or email.

**After 2026-10-28, the due date.** A supplier from whom nothing has been received becomes `no response`, which is not the same as declining.

Two further statuses need an explicit act. A supplier is `declined` only after saying in writing that it will not bid, and the statement is cited. A supplier is `extended` when the buyer grants a new due date, in which case both dates are recorded.